**Q: I honestly can't remember what I told the litigation-legal plugin during setup. Will the customize command show me what's in there before I pick something to change?**

Yes. The `/litigation-legal:customize` skill, part of Anthropic's claude-for-legal repository, tells Claude to display your litigation practice profile as a grouped map, with a one-line summary of each current value. The map has ten groups:

1. Company / who you are
2. Practice role
3. Side
4. Risk calibration
5. Landscape
6. House style
7. Severity vocabulary map
8. People
9. Workflow
10. Integrations

After listing them, the skill has Claude ask: "What would you like to adjust? Pick a section, or describe the change in your own words."